**Suppose I have to cut one Azure worker off from the Claude API while the rest keep running. How should federation be laid out so that's possible?**

Give each managed identity its own federation rule. In Workload Identity Federation, the rule is what lets a Microsoft Entra token be exchanged for an Anthropic access token. With one rule per identity, you can revoke a single workload's access and leave the others untouched, for example by disabling that workload's rule after its token leaks. A shared rule that authorizes several identities doesn't give you that separation.

In each rule, set `claims.oid` to that identity's full object ID, set `audience` to the token's exact `aud` value, and add `claims.tid` for your tenant.